Claude projects were the catalyst for Claude's adoption among HubSpot's marketing and customer success teams. Chief Marketing Officer Kipp Bodnar explained why: "Once somebody's done the hard work of finding the right context and creating a project with strong instructions, it just starts getting used and adopted." He added that those projects covered the tangential use cases other teams at HubSpot needed.